**Q: My Claude agent loop grabs just the first tool request from each response using `next(...)`. Does it need any special request setting?**

Pair that design with a `tool_choice` that turns off parallel tool use, meaning several `tool_use` blocks in one response. Anthropic's tool-using agent tutorial does this in its single-call loop (Ring 2), sending the setting on every request, both the initial one and those inside the loop. In the Python SDK:

```python
response = client.messages.create(
    model="claude-opus-5-6",
    max_tokens=1024,
    tools=tools,
    tool_choice={"type": "auto", "disable_parallel_tool_use": True},
    messages=messages,
)
tool_use = next(block for block in response.content if block.type == "tool_use")
```

The tutorial's Ring 3 loop is written to handle parallel calls. It goes through all the `tool_use` blocks in `response.content` and leaves this `tool_choice` setting out.